A citation helper running on `claude-opus-5-6` keeps refusing a site that is plainly on its approved list. The log shows the address arriving as bare `example.com`, and the parser finds no host in it.

Claude can leave the scheme out of a `navigate` URL in the browser toolset (beta, Python and TypeScript SDKs). The URL policy, the function that the SDK calls before `navigate`, should therefore add `https://` to a URL that doesn't start with a scheme before reading the host. In Python:

```python
import re

SCHEME_PREFIX = re.compile(r"[a-z][a-z0-9+.-]*:", re.IGNORECASE)

with_scheme = url if SCHEME_PREFIX.match(url) else f"https://{url}"
```

That change stays inside the policy. The driver's `navigate` method still receives the URL as Claude wrote it. The driver should add the scheme with the same test, so that the browser opens the URL that the policy checked.